Runway, the generative media company, identified direction as the missing piece in AI video. Its customers could already get a strong shot from one media model, but not a finished piece. A brand, agency or creator making a 30-second spot with AI still worked across five or six tools: a language model for the script, an image model for keyframes, a video model for each shot, audio models for voice and music, and an editor to cut it together. Many handoffs between them were manual and lost context.